**Questions and answers on MCP's small common types**

These answers describe the Model Context Protocol (MCP) schema version 2026-07-28, using its TypeScript notation.

*Which type marks a position in paginated data?*
`Cursor` does. It is declared as a `string` and described as an opaque token representing a cursor for pagination, which means an implementation has no defined structure to read inside it.

*How is success expressed when there is nothing to return?*
Through `EmptyResult`, which is defined as a `Result`. It indicates that the operation succeeded and it carries no data.

*What are `JSONArray` and `JSONObject`?*
They are the two container types for JSON data. Both are built on `JSONValue`, which in turn includes them, so values can nest:

```ts
type JSONArray = JSONValue[];
type JSONObject = { [key: string]: JSONValue };
type JSONValue = string | number | boolean | null | JSONObject | JSONArray;
```

A `JSONArray` is a list of such values, and a `JSONObject` maps string keys to them.

*Which fields of `InputResponseRequestParams` must be present?*
Only `_meta`:

```ts
interface InputResponseRequestParams {
  _meta: RequestMetaObject;
  inputResponses?: InputResponses;
  requestState?: string;
}
```

The `_meta` field has type `RequestMetaObject` and is inherited from `RequestParams`. The other two fields may be omitted: `inputResponses` has type `InputResponses`, and `requestState` is a string.

*Is an empty object valid as `InputResponseRequestParams`?*
No. It is a valid `JSONObject`, but it lacks the required `_meta` field.